**Is skill scanning in Claude Desktop free? And where do the skill's files get sent?**

It isn't free. In Claude Desktop on third-party (3P), skill scanning checks user-added skills and uploaded plugins for signs of malice by sending the text of their files to a Claude model on your organization's own inference provider. The request uses the same credential as the user's sessions. Your organization pays its inference provider for each scan, and the tokens that a scan consumes count toward the user's token limit. A user who is over that limit can get a **Not reviewed** result, which leaves the saved version unusable until a scan succeeds.